# How to make a first request for Security posture activities

Security posture activities record changes to attestations, which are a person's recorded statements about an organization's security controls. A security information and event management (SIEM) system can receive them as events when an integration reads them on a schedule from the Activity Feed of the Claude Compliance API. A single manual request is a good test before you build the schedule.

**1. Get a key.** You need a Compliance Access Key that covers the organization. It must carry either the `read:compliance_activities` scope or the `read:org_audit` scope.

**2. Send a filtered request.** The `activity_types[]` filter limits the feed to Security posture activities. `created_at.gte` is the earliest `created_at` to read, and `order=asc` puts the oldest activities first.

```bash
curl --fail-with-body -sS -G \
  "https://api.anthropic.com/v1/compliance/activities" \
  -H "x-api-key: $ANTHROPIC_COMPLIANCE_ACCESS_KEY" \
  -H "anthropic-version: 2026-10-21" \
  --data-urlencode "activity_types[]=org_security_control_attestation_updated" \
  --data-urlencode "created_at.gte=2026-10-20T00:00:00Z" \
  --data-urlencode "order=asc" \
  --data-urlencode "limit=5000"
```

**3. Inspect `data`.** Every element of the response's `data` array is one activity. For the type `org_security_control_attestation_updated`, the fields include `id`, `type`, `created_at`, `organization_id`, `organization_uuid`, `actor`, `control`, `action` and `status`.

**4. Interpret an empty result.** A response with nothing in `data` is valid. The feed contains only the changes made since it began recording these activities for your organization, so it stays empty until someone makes or changes an attestation. Confirm that the organization has Security posture activities, ask someone to attest to a control, wait a while and send the request again.